`params` is the hash inside each Message Batch request that holds the message settings in the Claude Ruby SDK. It appears next to `custom_id`, the label that identifies the request. A typical `params` hash names the model, sets a token limit and lists the messages:

```ruby
{
  custom_id: "request-1",
  params: {
    model: :"claude-opus-5-6",
    max_tokens: 16000,
    messages: [{ role: "user", content: "Summarize climate change impacts" }]
  }
}
```

The model here is written as a Symbol, `:"claude-opus-5-6"`, using Ruby's quoted Symbol syntax.